A token budget shown to the model is prompt text, supplied by some harnesses (the code that runs an agent), stating how many tokens the task has and how many remain. On Claude Fable 5.2, the size of that number affects how much the model spends. Anthropic tested coding tasks at `high` and `xhigh` effort and found that taking out a large budget reduced cost while performance stayed equivalent. Developers should try their own tasks without it.